Fifty rows is the most that any one change query fetches, and since date sorting isn't available on the Organization object, the seller's lead score decides which rows come first. If there is no score, the seller is told the results are unranked. The full total is known because `"recordCount"` is included among the requested properties, so the report can give the number of omitted matches and suggest a narrower scope: a single segment, or just the seller's owned accounts. These limits belong to the Common Room plugin's `watchlist` skill.